**I have a long cached conversation with Claude, and I'd like a different JSON shape on some turns. Will swapping the schema leave my prompt cache alone, since the messages are unchanged?**

It won't. On the Claude API, changing `output_config.format`, the field that holds the schema for JSON outputs (a structured outputs feature), invalidates any prompt cache for that conversation thread. Leaving the earlier messages untouched doesn't prevent this, because the format change is itself the trigger.

Suppose one turn asks for a contact object with `name` and `email`, and the next turn sends a different schema for a report. That switch invalidates the thread's cache. To avoid this cause of invalidation, send the same `output_config.format` value on each turn of the thread.